**Q: PR Steward pushed something I don't want. How do I back it out?**

Revert the commits from that push. PR Steward, the Claude agent that pushes fixes to GitHub pull requests you open, posts a progress comment after the push that says what changed and how to undo it, so find the commits there. The wording varies, but one might read:

```text
Pushed a1b2c3d: parse_date now accepts a date with no time zone, which is the case that test_parse_date covers. To undo it, revert a1b2c3d, or remove the claude-pr-steward-watching label to stop me entirely.
```

Here you would revert `a1b2c3d`. If you muted PR Steward's comments, look through the pull request's commit list for the fix instead. Its commits are authored by `Claude <noreply@anthropic.com>`.